**Q: I thought `available_tools_limit_exceeded` was only about tools defined inline. We've defined just a handful that way and still got it. What else counts?**

Two other limits share that code on the Claude Messages API. A request returns a 400 with `error.details.error_code` set to `available_tools_limit_exceeded` when more than 10,000 deferred tools (those marked `defer_loading: true`) are available after any message, or when the rendered tool text is larger than 4 MB (4,194,304 bytes). Count your deferred tools first, then look at how large your tool text has grown.

The limits you had in mind belong to the same set. For tools defined after the first user message, using the `inline-tools-2026-09-15` beta header on a supporting model such as `claude-opus-5-6`, no more than 10,000 may be available after any message, and their still-available definitions may total no more than 4 MB.